Reviewers at an online coding bootcamp want to open the record of a flagged Claude message and see right there which student account it came from, without a second lookup by message ID.

The developer can arrange this by setting `metadata.user_id` on each request to an opaque ID, a value that the bootcamp can match to an account in its own database. Under Enterprise Frontier Safeguards (beta), flagged messages are reported in a Safety Case that points to each message's Transcript, and the opaque ID comes back in that Transcript.

This is an additional way to trace a message to its sender. Anthropic's recommendation is to log the `id` (`msg_...`) of each Messages API response with your own user ID, and the bootcamp can do both.